A library's kiosk answers short questions about opening hours and shelf locations, and replies must come back quickly and cheaply. The developer remembers the Haiku line of Claude models being used for this kind of job but isn't sure which version is current.

Claude Haiku 5.5 is the latest Haiku model on Claude Platform. It's the suggested starting point when the lowest latency and price matter most, which covers real-time applications such as a kiosk.

Moving to it deserves some care. Claude Haiku 5.5 brings breaking changes, new features and behavior differences, all covered in "What's new in Claude Haiku 5.5" (https://platform.claude.com/docs/en/models/haiku-5-5/whats-new-haiku-5-5). The developer should read that page before switching, then run real visitor questions through the model and check accuracy, response quality and edge cases.